**`--plugin-url` in the Claude Code CLI**

`--plugin-url` makes Claude Code fetch a plugin `.zip` archive from a URL. The plugin is loaded for the current session only.

```bash
claude --plugin-url https://example.com/plugin.zip
```

There are two ways to supply more than one plugin. The flag can be repeated, once per URL, or the URLs can be separated by spaces inside a single quoted value:

```bash
claude --plugin-url "https://example.com/a.zip https://example.com/b.zip"
```